Getting a 409 while updating an agent in Claude Managed Agents can be surprising when the request's fields are identical to the stored ones. Matching field values don't avoid the error, since the comparison is between version numbers. The remedy is to read the agent again, for example with `GET /v1/agents/{id}`, and then retry. The cause is a `version` supplied to `POST /v1/agents/{id}` that differs from the agent's current version.